**Q: Five hundred users, each with their own Slack login, one product. Is that five hundred agent definitions?**

One agent can cover the product. In Claude Managed Agents (beta, header `managed-agents-2026-04-01`), a vault is the collection of third-party credentials for one end user, and the reference to a vault is a per-session parameter. You supply it by ID at the time you create a session.

This splits the work across two resources. The `agent` resource is the level at which you manage your product, and the `session` resource is the level at which you manage your users. For your case, give each user a vault holding their Slack credential, then reference that user's vault when you start a session for them.